Teams that want an Anthropic organization's role-based access control (RBAC) groups described in Terraform code can use the Anthropic Terraform provider from the GitHub repository anthropics/terraform-provider-anthropic. Because the provider is public beta pre-release software, a configuration written today may need changes later if breaking changes arrive. The resource that represents one such group in that provider is named `anthropic_beta_rbac_group`.